Some administrators prefer to enter Claude Desktop settings directly in a management console or a profile editor rather than assembling them in the app's configuration window. What they need is the set of settings their device management tool is able to control, with every value left for them to fill in. Claude Desktop provides this as an exportable, value-free file called a configuration template.